**Can the model decide a task is too easy for the advisor checkpoint?**

*Example: renaming one variable.*

Not under the Hard rule found in Anthropic's Haiku coding prompt (for Claude Haiku 4.5 executors) and its Opus checkpoint prompt for the advisor tool (beta). The rule calls itself "a checkpoint, not a difficulty judgment" and covers one-line edits. Before a task's first `write_file`, `edit_file`, or state-changing bash call, the executor must have called the advisor, the stronger model it consults, either in that same turn or earlier. For your rename, the executor can run `grep` or `find` to locate usages and `ls` or `cat` to inspect files, since those read-only commands aren't state-changing. It then calls the advisor and makes the edit. The Opus prompt isn't a default; add it only after observing under-calling.